Access to a shared Claude chat on claude.ai can be taken back in three ways. Deleting the chat removes the shared snapshot that invited people were viewing and leaves the link dead. Cutting off a single person is done by clicking "Share" on the chat and removing them from the People with access list. To end access for all recipients immediately from that same share dialog, click "Turn off."